A platform engineer at a retailer built an MCP server whose reporting tool queries a large sales database and takes a long while to answer. She wants to control how long Claude Desktop waits on such a call for everyone in the company, and she had been planning to split the report into smaller tools just to keep each call short.

The setting she needs is the MCP tool call timeout. Claude Desktop v1.37937.0 (2026-08-25) added it as the managed configuration key `mcpToolTimeoutSec`, of type `integer`. That is the MDM name, deployed through a plist or the registry. The JSON form, for a local file or bootstrap remote configuration, uses a shorter name, `toolTimeoutSec`, under `mcp`:

```json
{
  "mcp": {
    "toolTimeoutSec": "<integer>"
  }
}
```

She substitutes her chosen whole number for the placeholder.